**`legal_attestation_required` (HTTP 400)**

`legal_attestation_required` is an error code of the Admin API's Approve Connector Request endpoint, delivered with HTTP status 400. It means that the organization must accept legal terms each time it enables a connector. Only a signed-in owner can accept them, so the API cannot enable the connector. An owner who enables it in claude.ai approves the Connector Request, which gathers the members' requests for that directory connector. The endpoint belongs to the Connectors API, which is in beta for Claude Enterprise organizations and is not available to Claude Console organizations or organizations with HIPAA readiness enabled.